**I'm browsing the Code w/ Claude 2026 lineup and spotted "Building with Claude on Google Cloud." I'm guessing it's one of those demos where you just watch somebody code up a toy and never get to touch the result. Is that fair?**

Not by the session's own description, which tells attendees, "You can test the finished app at the end of the session." The project is a feedback app, and the presenters of "Building with Claude on Google Cloud" say that the build spans five roles and the full software lifecycle. It is described as a live build taken from zero to deployed in thirty minutes, so the app that attendees try at the end is the one assembled during the session.